**Does switching models break the review tooling?**

A recipe-scaling app calls the Messages API with `claude-sonnet-4-6` on the Claude API and plans to move to `claude-haiku-5-5`, possibly through Claude Platform on AWS. Its developer wonders whether the tool that fetches and answers Anthropic's flagged-message cases will still be supported.

That tool uses the Safety Cases API, part of the Compliance API, which is in beta on every model. Messages API support is in beta for all models on three platforms: the Claude API, Claude Platform on AWS, and Claude Models on Google Cloud (Anthropic managed). The model change leaves availability as it is.

The platform change does bring different read limits. On AWS and Google Cloud, an organization gets 40 message reads per minute, can't read messages sent with a user profile, and must omit the `anthropic-user-profile-id` header from every read.